To change privilege labeling, deadline warning rules or the plain-language standards applied to client-facing outputs, a user of Anthropic's legal-clinic plugin looks under Output safeguards in the clinic's profile. Active students, rollover rules, handoff memo format and the current term sit under Semester. Whether templates such as housing, immigration, family, small business or expungement are switched on, along with local overrides, is tracked in Practice-area templates. The skill that displays these groups is `/legal-clinic:customize`, from the anthropics/claude-for-legal repository.